**What kinds of problems does the Zoom plugin's Electron troubleshooting page for the Meeting SDK actually cover?**

It covers four. The page is titled "Common Issues" and belongs to the Zoom plugin, a Claude plugin for planning, building and debugging Zoom integrations, kept in the partner-built folder of the anthropics/knowledge-work-plugins repository on GitHub. Its four categories are a Meeting SDK that initializes but then fails to join a meeting, native addon load failures, callback silence or partial feature behavior, and raw data instability. Each category comes with three short checks or fixes for Electron apps. The file lives at `partner-built/zoom-plugin/skills/meeting-sdk/electron/troubleshooting/common-issues.md`.